`AudioRawData` is the Zoom Meeting SDK object that carries raw meeting audio into a bot's audio callbacks. The Linux transcription bot guide in the Zoom plugin (anthropics/knowledge-work-plugins) reads four things from it. `GetSampleRate()` gives the sample rate, typically 32000 Hz. `GetChannelNum()` returns 1 for mono or 2 for stereo. `GetBufferLen()` gives the buffer's length, and `GetBuffer()` returns a `char*` to the audio data.

```cpp
uint32_t sample_rate = data->GetSampleRate();  // Typically 32000 Hz
uint32_t channels = data->GetChannelNum();     // 1 (mono) or 2 (stereo)
uint32_t buffer_len = data->GetBufferLen();
char* buffer = data->GetBuffer();
```